Devika maintains an agent that cleans up spreadsheets for an accounting team, and some runs feel slow. She suspects the shell commands that the agent runs, so she has been wrapping print statements around them to see where they occur.

The OpenTelemetry spans emitted by the Claude API and the Anthropic SDK include tool spans, and the tool can be read from the span's name. A tool span's name has three parts: a fixed name, a space, and the tool name. For the bash tool, an example is:

```
anthropic.tool_use bash
```

Here `anthropic.tool_use` is the fixed part and `bash` is the tool. Devika can search her traces for that exact string, including the space, to isolate the bash steps. Spans for requests follow a different pattern: they are named after the API method, as in `anthropic.sessions.events.send`.